After editing a federation rule (an authorization rule linking an external OIDC identity to Anthropic), an administrator can confirm its settings in the Claude API response. The slug, such as `prod-deploy-pipeline`, is in `name`, the descriptive text in `description`, the scopes granted on minted tokens in `oauth_scope`, and the numeric token lifetime in `token_lifetime_seconds`. A name-to-string map called `attributes` is present too, but it is unsupported so far: a non-empty value in the request draws a 400. These fields come from Update Federation Rule, the beta `POST /v1/organizations/federation_rules/{federation_rule_id}` endpoint, which takes an `org:admin` OAuth token and no Admin API keys.